An online course platform grades essays with Claude Fable 5.1, using about 100 million input tokens and 10 million output tokens a month. The developer is asked whether upgrading to Claude Fable 5.2 will raise the bill.

At the same volume it falls. Claude Fable 5.2 and Claude Mythos 5.2 cost $8 USD per million input tokens and $40 USD per million output tokens, against $10 USD and $50 USD on Claude Fable 5.1 and Claude Mythos 5.1. That volume comes to $1,200 instead of $1,500. Prompt cache reads on the two 5.2 models are $0.20 USD per million tokens, down from $0.25 USD on the 5.1 pair; cache read prices differ by model, so these figures apply only to those models.

Both 5.2 models have a 1M token context window by default and allow up to 128k output tokens per request.